Fetching a copy of one version of a Skill is something Microsoft Foundry cannot do, even on a Hosted on Anthropic deployment, which is the only kind of Foundry deployment where Claude's Agent Skills are offered. A script that includes such a download step has to account for that gap. The unsupported call is the skill version download endpoint, `GET /v1/skills/{skill_id}/versions/{version}/content`.